`userinfo_no_id_token` appears in this Claude apps gateway log line:

```
refresh failed request_id=<id>: invalid_token (…) (at userinfo_no_id_token, …)
```

The identity provider (IdP) accepted the refresh token but returned no id_token, so the gateway asked the IdP's userinfo endpoint for the user's claims, and the IdP rejected the refreshed access token there. The gateway answers `temporarily_unavailable`, so Claude Code keeps the refresh token but can't renew the session. Developers see `Cloud gateway session expired` every `session.ttl_hours`. Gateway versions before v2.1.260 log the line without the `(at …)` detail.